A developer used to the pre-built PowerPoint, Excel, Word and PDF Agent Skills on claude.ai or the Claude API will find one Claude product where those document Skills are absent. The same product does accept custom Skills, meaning packages of instructions and resources that the developer writes around a `SKILL.md` file. That product is Claude Code.